# Scope-matching exercise for the Claude Compliance API

A Compliance Access Key, created by a Claude Enterprise owner, carries one or more scopes. For each task, name the scope or scopes that the key must hold.

1. Feed Activity Feed events into an audit pipeline.
2. Read the effective settings in force for organizations under the parent organization.
3. Read an organization's Security posture and learn who made each attestation.
4. List members' personal plugins through the Admin API.
5. Remove a user's code artifact.

## Answers

1. **`read:compliance_activities`, and nothing more.** If the key covers the parent organization, the events come from the parent and from all of its linked organizations.
2. **`read:compliance_org_data`.** The same scope reads organization metadata: names, types, roles, and groups. It stops short of user listings and group membership, which belong to `read:compliance_user_data`.
3. **Both `read:compliance_org_data` and `read:compliance_user_data`.** The first returns the posture itself, which is the current results of most security controls plus the attestations shown in the response. The pair together reveals the attester as a user ID, where the endpoint returns it.
4. **`read:compliance_org_data`.** Used with the Admin API, it reads plugins and plugin marketplaces, down to members' personal plugins and their files. The organization's connectors and members' connector requests (in beta) are readable too. Expect user IDs in these results, and sometimes names and email addresses.
5. **`delete:compliance_user_data`.** It permanently deletes user chats, files, projects, and code artifacts. Leave it off the key of an eDiscovery tool that reads chats and files without ever deleting them.